# Measuring projects in Claude Enterprise: classic and new

Claude Enterprise reporting distinguishes classic projects from the new projects experience, which is in beta for Claude Enterprise organizations. In the Claude Enterprise Analytics API, daily usage of the new experience is served at `GET /v1/organizations/analytics/projects`. The classic project usage endpoint does not include it and reports only classic projects.

The Compliance API shows which projects belong to the new experience. Its project endpoints return them with IDs starting with `chan_` and with `is_coordinated` set to `true`. Their sessions are available from the remote session endpoints, and the `project_ids[]` filter on the remote session list narrows results to named projects. That filter accepts IDs of new-experience projects alone.

Project figures were also affected by a correction scheduled for November 24, 2026. The Get Chat Project Usage endpoint had been dropping some messages in project chats, for example messages sent after a chat moved into a Cowork cloud session (a sandbox where Claude runs code). The corrected endpoint counts most of them. More projects can show up, and `message_count`, `distinct_conversation_count` and `distinct_user_count` can be larger. The correction covers data for November 20, 2026 (UTC) and later, so figures pulled earlier for those days can change, while days before November 20 are not recounted.

List User Activity changes in parallel when filtered by `project_id`: more users can be listed, `last_activity_date` can move later, and `message_count` and `distinct_conversation_count` can grow. One result looks paradoxical. A filtered chat `message_count` for a user can be higher than the unfiltered figure. The unfiltered response places some of those messages in `chat_cowork_unified_metrics.sessions.message_count`, and so they are absent from its chat count.